**The `tests/` directory of the Browser Use Demo**

The `tests/` directory of the Browser Use Demo in Anthropic's claude-quickstarts repository holds four Python files, according to its README. `conftest.py` supplies shared fixtures and mocks, and the other three contain the tests, with the approximate counts that the README gives:

```
tests/
├── conftest.py                      # Shared fixtures and mocks
├── test_message_renderer.py         # MessageRenderer class tests (~300 test cases)
├── test_streamlit_helpers.py        # Helper function tests (~150 test cases)
└── test_integration.py              # End-to-end integration tests (~50 test cases)
```